In a sports-league scheduling company's cluster, the mail server presents a certificate signed by an in-house authority. The platform engineer runs self-hosted Claude Managed Agents on Kubernetes, and the server must trust that certificate before it can send risk detection emails over STARTTLS.

What she does depends on `server.trustedCA.configMapName`, the value naming the ConfigMap of trusted certificates.

When it is already set, she adds the new certificate to that ConfigMap's `ca.pem`. Adding is the right move because other connections can use the same file.

When it is not set, she creates a ConfigMap from her `ca.pem`:

```bash
kubectl -n cma-server create configmap cma-trusted-ca --from-file=ca.pem
```

She then sets `server.trustedCA.configMapName` to `cma-trusted-ca`.

Either path ends with a server restart, which fails a risk detection check if one is running.